Six operations sit under Quote, the largest of eight tags. Deal Registration and Subscription hold five each, Account Management and Order hold four each, and Billing, Platform and Product Catalog hold three each. Together these make 33 endpoint operations spread over 31 path templates. Those are the coverage figures that the Zoom plugin's Commerce reference, in anthropics/knowledge-work-plugins, reports for the Zoom Commerce API.